**I'm not on a technical team. Am I right that only developers can make agents in Gumloop?**

No, that isn't how Gumloop describes its AI agent platform. According to its Claude Marketplace listing, Gumloop lets anyone at a company build and use agents to automate their work, so building is not presented as a job reserved for developers. On the question of which model sits behind those agents, the listing says teams can choose Claude as the model their agents use. That choice works within company limits, because IT controls which models agents in Gumloop use.